**Design note: managed MCP servers for a Claude Desktop rollout**

This note covers the MCP (Model Context Protocol) servers that we deploy through `managedMcpServers` in Claude Desktop's managed configuration.

**Naming and skills.** Each entry gets a `displayName`, the name that users see, which v20.24353.0 (2027-01-05) introduced. That release also gave remote entries `skillsEnabled`, which lets Claude use the skills a server offers. It is off by default, so we set it only on the remote servers whose skills we want.

**Web search and fetch.** For a server that should run Claude's web search, `replacesBuiltinTools.WebSearch` (also from v20.24353.0) names the tool of that server that does it. Blocking fetches to a domain is a separate setting: the same release made `WebFetch(domain:…)` entries in `disabledBuiltinTools` apply in chats, tasks and Code sessions.

**Approval prompts.** Release v20.12914.0 (2026-12-31) stopped more tools from asking. In Code's Auto and Bypass permissions, this covered most write tools of built-in Microsoft 365. In chats and tasks, it covered `slack_send_message_draft` and the read tools of an `http` entry named Microsoft 365 or `m365`, including spellings with `-`, `_` or other capitals. The name of an entry therefore affects its prompts. Where we want a prompt, `toolPolicy` must say `ask`.

**Local servers.** Setting `isLocalDevMcpEnabled` to `false` doesn't stop every local server. In v20.24353.0, local MCP servers of plugins that an administrator requires or installs for all users began to start in Code sessions under `false`, unless `allowedPluginMcpServers` is set. For organizations with the Enterprise Admin Console, `false` also ceased to stop Claude in Chrome.